**I own our Enterprise org. What should I check in settings before people move off standalone Claude Design?**

Confirm that both artifacts and design systems are turned on for your organization. This check applies to Team and Enterprise owners alike, but it matters especially for you, because design systems are off by default on Enterprise plans. Also set a default design system for the organization, which helps members on Team and Enterprise plans get the most out of artifacts. The standalone Claude Design site, claude.ai/design, closes on December 14, 2026, so finish these checks while members still have time to move their work to Claude.